**Q: "Claude Platform on AWS" and Amazon Bedrock are both AWS, so they shut off old Claude models on the same day, right?**

No, they are on different schedules. Anthropic's deprecation statuses and retirement dates for Claude models apply to four platforms: the Claude API, Claude Platform on AWS, Claude Models on Google Cloud (Anthropic managed) and Microsoft Foundry. Amazon Bedrock sets its own schedule.

Google Cloud has the same kind of split. The Anthropic-managed offering follows Anthropic's dates, while Claude Models on Google Cloud (Google managed) sets its own. Claude Sonnet 4.5 shows the difference: it was retired on Nov 30, 2026 on the four platforms above, yet Amazon Bedrock's `bedrock-runtime` still serves it. Identify the exact offering you use, not just the cloud vendor, before you trust a date.